**The migration in the self-hosted Claude Managed Agents 0.20.0 upgrade**

A migration is a change to the database schema, and the upgrade of self-hosted Claude Managed Agents to 0.20.0 includes one that can't be undone. As a result, rolling back might require restoring a backup, and a restore loses everything written after that backup was taken. The upgrade also calls for a maintenance window, since the server is unavailable while you switch from the old release to the new one.